A firmware engineer named Tobias has inherited a Rust codebase for a sensor board. He needs to jump from a call to the place where the function is written, see every spot where a type is used, and learn about errors as they appear, all while working in Claude Code.

The Rust Analyzer LSP plugin for Claude Code covers each of these needs. Its listing names four features, which it calls IDE-quality: go-to-definition, find-all-references, intelligent code completion, and real-time diagnostics. Go-to-definition takes Tobias to where a function or type is declared, and find-all-references lists its uses. The diagnostics come from two tools, rustc and clippy. These features are available because the plugin connects the official Rust language server, rust-analyzer, to Claude Code.